**About 10 percent more output for a reliable plan**

Roughly 10 percent more output tokens was the price Anthropic measured for having Claude Opus 5.6 reliably tell the user its plan before starting agentic coding work. Both the dependable plan and the added tokens came from one system prompt addition, the text that asks for progress updates:

```text
Before you start, tell the user in a sentence or two what you plan to do. While you work, give the user a short update alongside your next tool call whenever you start a major new part of the work, change your plan, or launch something slow.
```